Half-finished proofs keep turning up at an online print shop. Its PHP worker stops listening the first time the layout agent goes quiet, including moments when the agent is only waiting for an answer from the worker. In Claude Managed Agents, a `session.status_idle` event comes with a stop reason. If `$event->stopReason->type` is `requires_action`, the session is waiting on the client, for instance for a decision on a paused tool call, and the loop must keep streaming. With the PHP SDK, the check inside `foreach ($stream as $event)` becomes:

```php
// requires_action: waiting on you, keep streaming
if ($event->type === 'session.status_idle' && $event->stopReason->type !== 'requires_action') {
    break;
}
```

An idle event ends the loop only when its stop reason type is something else. Paused calls are answered at their own tool-use events, and `$stream`, from `$client->beta->sessions->events->streamStream()`, stays open to deliver what follows.